**`NO_PROXY` and alt + v in Claude Code 1.0.93**

`NO_PROXY` is an environment variable that Claude Code began supporting in version 1.0.93, released August 26, 2025. It bypassed the proxy for the hostnames and IPs specified in it. The same version added alt + v, a shortcut for Windows, which pasted images from the clipboard into Claude Code.